Sofia wants a review agent to wake up whenever someone opens a pull request on her team's repository. The end-to-end GitHub example in SEP-3415, the MCP Events extension (created 2026-10-05), shows this with webhook delivery through a forward proxy. The client SDK calls `events/subscribe` on a GitHub MCP server with:

```
{name: "pull_request.opened",
 arguments: {repo: "acme/webapp"},
 delivery: {mode: "webhook", url: "https://proxy/.../hooks", secret: "whsec_..."}}
```

The server answers with `{id, refreshBefore, cursor, truncated}`. When a pull request opens later, the server POSTs `{eventId, name, timestamp, data, cursor}` with a Standard Webhooks signature to the proxy URL. In the example, `data` holds the pull request's number, title, author and URL. The forward proxy buffers events and serves them to the client over poll or push, and the client SDK then invokes Sofia's agent with the event payload.